KitScout, a plugin on the Claude Marketplace, includes one connector and three skills. The connector is named Kitscout and connects to mcp.kitscout.dev. The three skills are before-you-build, which applies before code is written for something new; check-my-stack, which checks the user's installed agent tools; and find-agent-tools, which applies when the user asks which tool to use for a product or task.